The `--mcp-debug` flag ran Claude Code in MCP debug mode, which gave more information about MCP server errors. It was added in version 0.2.31 of Claude Code, Anthropic's agentic coding tool for the terminal, in the same release that introduced custom slash commands based on Markdown files in .claude/commands/ directories.